A logistics company runs its shipment-tracking assistant on AWS, while a subsidiary it acquired runs everything on Microsoft's cloud. The platform team wants one Claude model for both and would rather not wait on an approval process. Claude Fable 5.2 fits. It is available on the Claude API, Amazon Bedrock (through `bedrock-runtime`), Claude Platform on AWS, Claude Models on Google Cloud (Anthropic managed), Claude Models on Google Cloud (Google managed), and Microsoft Foundry.

The parent company can use either AWS option, and the subsidiary can use Microsoft Foundry. For a quick prototype, the team can call the Claude API directly, where Claude Fable 5.2 needs no access approval. The model ID is `claude-fable-5-2` everywhere except Amazon Bedrock. There, requests go to the `bedrock-runtime` endpoint with an inference profile ID such as `global.anthropic.claude-fable-5-2`.